**Q: How old is the charter for the MCP Transports Working Group?**

The initial charter of the Model Context Protocol (MCP) Transports Working Group was dated 2026-08-23, that is, August 23, 2026. This date appears as the earliest entry in the charter's changelog, where the change was recorded as "Initial charter". A charter here is the document that sets out the group's mission, scope, leadership, decision rights and operations. One later changelog entry followed, dated 2026-11-06, which recorded that the group's roster listed Shaun Smith and Kurtis Van Gent as the working group's Leads.